`with_raw_response` is the Python SDK's raw-response accessor, which gives access to Claude API response headers such as `anthropic-organization-id` and `anthropic-workspace-id`. Every SDK except Ruby has an equivalent; Ruby reads headers with middleware.

| SDK | Raw-response accessor |
| --- | --- |
| Python | `with_raw_response` |
| TypeScript | `.withResponse()` |
| Java | `.withRawResponse()` |
| C# | `WithRawResponse` |
| Go | `option.WithResponseInto()` |
| PHP | `->raw` |
| Rust | `.with_response()` |